**Networking gave me a forward proxy address that allows connections to Anthropic. Is the network side finished for our Claude Enterprise MCP tunnel?**

That covers one of three arrangements, and all three apply to any install behind a forward proxy, new or existing.

1. The address of a forward proxy that allows the tunnel stack's connections to Anthropic. You have this one.
2. A path for other outbound connections, such as image pulls. Only connections to Anthropic use the forward proxy address you give the stack, so the rest need their own route.
3. An entry for the forward proxy's egress address on your organization's IP allowlist. Organizations without an IP allowlist can ignore this item.